A request built with the Anthropic Go SDK may call for a struct in some position where you want the Claude API to receive a different kind of value, such as the plain number `12` instead of an object. The SDK handles this with a generic function that takes the struct type in brackets and the replacement value in parentheses. That function is `param.Override`; the placeholder type `FooParams` below stands for whichever struct you are replacing.

```go
custom := param.Override[anthropic.FooParams](12)
```